An application that needs a dependable record of what its Claude Agent SDK hooks decided should write its own log or send decisions over a dedicated output channel. The message stream is not a reliable substitute. A hook's user-facing `systemMessage` shows up there for some events and not others, and that path requires Claude Code v2.1.227 or later. When it does appear, it arrives as an `SDKInformationalMessage`.